**Where does the layout of the ai-governance-legal practice profile come from, and do I have to create the config folder by hand first?**

The layout comes from a template at `${CLAUDE_PLUGIN_ROOT}/CLAUDE.md`, which the cold-start-interview skill in Anthropic's claude-for-legal repository uses as its section scaffold. The completed practice profile, the record of how your AI governance team works, is written to a separate config path:

```
~/.claude/plugins/config/claude-for-legal/ai-governance-legal/CLAUDE.md
```

You don't need to make the folder beforehand, because the skill creates parent directories as needed.